A routine dependency bump stops the nightly build of a seismic-data summarizer written in Go. Nothing in its own code changed, yet the compiler reports `unknown field` on a struct literal that calls Claude's beta API, and the field name ends in an odd plural.

The latest version of the Claude Go SDK drops a stray `s` from several beta union field names, and older v2 versions (also on API version `2026-10-21`) keep it. These four have no constructor in v2, so the field name is what gets edited:

- `OfBetaManagedAgentsMultiagentSelfs` becomes `OfBetaManagedAgentsMultiagentSelf`.
- `OfBetaManagedAgentsAgentWithOverridess` becomes `OfBetaManagedAgentsAgentWithOverrides`.
- `OfBetaManagedAgentsModelConfigsEffortBetaManagedAgentsEffortLevel` becomes `OfBetaManagedAgentsModelConfigEffortBetaManagedAgentsEffortLevel`.
- `OfContainers` becomes `OfContainer`, in the beta unions only.

`MessageCreateParamsContainerUnion` is the exception and keeps `OfContainers`, so those uses stay untouched. Whenever Go flags one of these names as `undefined` or `unknown field`, trying the other spelling is the fix.